**Q: We use RingCentral at work. Is there any way to get Claude to work with it, and what would it cover?**

Yes. The Claude marketplace on claude.com lists a RingCentral plugin, with an "Add to Claude" link on its page. It covers two parts of RingCentral: the phone service and Team Chat.

According to the listing, the plugin lets you review calls, voicemail, SMS and faxes, and it lets you find colleagues. You can also use it to manage messages, tasks, notes, events, teams, webhooks and Adaptive Cards. The work is divided among named skills that come with the plugin, such as call-recap for summarizing a recent call and fax-inbox for going through recent faxes.